**Q: Am I right that the Zoom plugin for Claude treats hooking into Zoom's AI Companion and adding my own AI features as two different guides?**

Yes. The use-case index of the `zoom-general` skill, in the partner-built Zoom plugin of anthropics/knowledge-work-plugins, lists them separately. "AI Companion Integration" connects Zoom AI Companion capabilities into your app workflow, while "AI Integration" adds summarization, transcription, or assistant logic using Zoom data surfaces.

Three more guides cover assistance flows. "Team Chat LLM Bot" builds a Team Chat bot with LLM-powered responses, "Customer Support Cobrowsing" implements customer-agent collaborative browsing support flows, and "Form Completion Assistant" builds guided flows for form filling and completion assistance.